**Connector request endpoints**

`GET /v1/organizations/connector_requests` and `GET /v1/organizations/connector_requests/{directory_connector_id}` return one entry for each connector that current members asked for. An entry gives the status (`pending`, `approved`, or `denied`) and who decided. `GET /v1/organizations/connector_requests/{directory_connector_id}/requesters` returns one entry for each time a current member asked. All three belong to the Admin API's Connectors API, in beta for Claude Enterprise organizations without HIPAA readiness enabled.

```bash
curl --fail-with-body -sS \
  "https://api.anthropic.com/v1/organizations/connector_requests" \
  -H "x-api-key: $ANTHROPIC_COMPLIANCE_ACCESS_KEY" \
  -H "anthropic-version: 2026-10-21" \
  -H "anthropic-beta: ce-connectors-2026-09-16"
```